# How to rerun a session against the same agent version and code

To compare two runs in Claude Managed Agents, hold the inputs fixed. The feature is in beta and needs the `anthropic-beta: managed-agents-2026-04-01` header. A session runs a stored agent in an environment, and all the settings below belong to the CreateSession body.

1. **Name the agent version.** A plain string such as `"agent_abc123"` resolves to the latest version, which may differ between runs. The object `{type: "agent", id, version}` selects one version.
2. **Choose the checkout.** A `github_repository` resource must have `url` and `authorization_token`. Its optional `checkout` takes a branch, `{"type": "branch", "name": "main"}`, or a commit, `{"type": "commit", "sha": "..."}`. Use the commit form to name exact code. With no `checkout`, the default branch is used.
3. **Know the path.** Leaving out `mount_path` puts the repository at `/workspace/<repo-name>`. For the URL below, that is `/workspace/storefront`.
4. **Send the same prompt.** Place a `user.message` in `initial_events`, so that creating the session delivers the message and starts the agent loop.
5. **Label the run.** The optional `title` string and `metadata` key-value pairs can record which run this is.

```json
{
  "agent": { "type": "agent", "id": "agent_abc123", "version": 2 },
  "environment_id": "env_abc123",
  "title": "Checkout review, run B",
  "metadata": { "run": "B" },
  "async_tools": { "type": "enabled" },
  "resources": [
    {
      "type": "github_repository",
      "url": "https://github.com/owner/storefront",
      "authorization_token": "ghp_...",
      "checkout": { "type": "commit", "sha": "..." }
    }
  ],
  "initial_events": [
    { "type": "user.message", "content": [{ "type": "text", "text": "Review the cart module." }] }
  ]
}
```

The body also shows `"async_tools": {"type": "enabled"}`, another field that CreateSession accepts; give it the same setting in both runs. Validation of `initial_events` is all-or-nothing, and `system.message` events are not accepted there.